**What overall design does the Zoom Meeting SDK's Electron wrapper use?**

It follows a service + controller + event callback model. That description comes from the Meeting SDK Electron architecture guide in the partner-built Zoom plugin, which lives in Anthropic's knowledge-work-plugins GitHub repository. The three parts map onto how an app works with the wrapper. Services include a meeting service facade and a settings service. Controllers handle individual features, such as audio or chat. Event callbacks are what the app registers before it invokes an asynchronous action, so that it can handle the result or error code that comes back.